A per-piece figure obtained by dividing a lot price was never quoted by the supplier, so if it is displayed it carries the label "derived from a lot price, not quoted" and is not ranked. A bid lacking a unit price at a given quantity shows "not quoted per unit" next to the contents of `as_quoted`. For bids that do have a unit price, the computed product of unit price and break quantity fills the Extended column in the comparison produced by the supplier-quote-request skill of Claude for Manufacturing.